Some language models reach a point where they stop listening however an instruction is phrased, according to an engineer who had worked with many of them. He reported a different experience with one model: "With Claude 3.5 Sonnet, it keeps listening and follows instructions more reliably." The engineer was Mike Chu, engineering lead and co-founder of Cove, a visual workspace where users think alongside an AI collaborator.